During a rolling deploy, a hotel front-desk assistant runs old and new servers side by side, and guests' chats bounce between them. The new build sends server-side `fallbacks` to the Claude API; the old one doesn't. Chats start failing with a 400 whose `error_code` is `thread_fingerprint_mismatch`. These chats are message threads, the Messages API beta (header `message-threads-2026-08-12`) that stores a conversation so later requests send only new messages. A thread's fixed fields must stay the same across its requests. On the Claude API, `fallbacks` goes on every request of a thread or on none: its value may change, but adding or dropping it triggers this error. A top-level `cache_control` is a fixed field too. The team can keep each chat's fixed fields as they were at creation, or start a new thread with the full conversation and the new settings.